**The file size check: a deterministic command hook**

The file size check in the plugin-dev hook migration guide for Claude Code plugins illustrates validation that should remain a command hook, a hook that runs a script, because it is deterministic. The script gets the size with `stat` and denies anything above 10000000:

```bash
file_path=$(echo "$input" | jq -r '.tool_input.file_path')
size=$(stat -f%z "$file_path" 2>/dev/null || stat -c%s "$file_path" 2>/dev/null)

if [ "$size" -gt 10000000 ]; then
  echo '{"decision": "deny", "reason": "File too large"}' >&2
  exit 2
fi
```

The reason it reports is "File too large", and the rejection is signalled with `exit 2`.